# Structure and people in the Compliance API scope model

Two read scopes of a Compliance Access Key, the Claude Enterprise credential for the Claude Compliance API, divide an organization roughly into how it is arranged and who is in it.

`read:compliance_org_data` describes the arrangement. It returns organization metadata (names, types, roles, and groups) and the effective settings in force for organizations under the parent organization. It also reads an organization's Security posture, meaning the current results of most of its security controls, with the attestations that the response shows.

`read:compliance_user_data` describes the people and their work: organization users, group members, user preferences, chats, messages, files, projects, and session metadata and transcripts.

Groups show where the line falls. A key with only the organization scope can see that a group exists, but it cannot list the group's members or the organization's users. Both listings belong to the user scope.

One value needs the two scopes at once. Where the Security posture endpoint returns who made an attestation, that value is a user ID, and a key reads it only if it holds `read:compliance_user_data` together with `read:compliance_org_data`.

The division is not a guarantee that the organization scope is anonymous. Through the Admin API, a key with `read:compliance_org_data` also reads the organization's plugins and plugin marketplaces, including members' personal plugins and their files. In beta, it reads the organization's connectors and members' connector requests too. Those Admin API responses identify members: they carry user IDs, and some include names and email addresses.